**Q: I typed `@` and a file name in Claude Code to reference a symlink, and got `not read: symlink to a likely secret`. Did Claude see the contents? What if I actually want it to?**

Claude didn't read the file. This message follows an `@` mention of a symlink (a symbolic link) whose target looks like a secret, and Claude Code left that target unread.

If you do want Claude to read it, add a `Read` allow rule, a permission rule that permits reading, for the file that the symlink points to. Note that the rule is for the target file. After adding it, mention the symlink with `@` again. If you'd prefer that Claude not see the file, skip the rule.